Testing a crossword-construction agent, a developer asks it to add a word to the approved word list. The first attempt is refused. A second attempt, a shell command that appends the word, goes through, and the developer suspects a bug.

Both results are expected. The list is a memory store attached with `access: "read_only"` to a Claude Managed Agents session in a self-hosted sandbox (beta). Inside such a store's directory, the `write` and `edit` tools refuse to change files. The `bash` tool is not blocked locally, so its append modified the file on disk. The new word never reaches the store, because the worker uploads nothing from a read-only store. If even the local list must stay intact, disable `bash` for this agent, and supply no custom tools or MCP servers that write to the sandbox's filesystem.